During a rehearsal for undoing an upgrade, the agent servers of a library-catalog vendor stall. The test put self-hosted Claude Managed Agents release 0.18.0 behind the vendor's PgBouncer 1.26, which runs in transaction mode. The old configuration files were prepared correctly, so the engineer looks elsewhere.

That combination is a known hazard. Releases 0.18.0 and earlier can stall behind PgBouncer 1.26 or later when it is in transaction mode.

The remedy is to leave transaction mode when rolling back to any of those releases. It is one of the changes made outside the old release's files, meaning the Kubernetes values files or the Docker Compose `.env` and `compose.config.yaml`, so it needs a separate entry in the vendor's rollback plan.